Claude Opus 5.5 was the model behind Anthropic's figures for re-running failures at higher effort, computed on a SWE-bench Pro subset where tests check each result. Effort sets how much thinking, tool calling, and self-verification the model does, and the re-run costs include the failed cheap attempts.

| Policy | Solved | Cost per task |
| --- | --- | --- |
| First pass `low`, re-runs `high` | About 97% | About $0.17 USD |
| First pass `medium`, re-runs `high` | About 97% | About $0.24 USD |
| `high` throughout | 95.3% | $0.29 USD |

The `low` first pass failed on 13% of tasks.